Priya maintains a small open-source file server, and she has lost whole afternoons to security tools that list hundreds of warnings, most of them harmless. She wants to know whether a quick scan will bury her in noise again.

In the Claude Security plugin for Claude Code, a finding reaches the report only after it survives verification, and this holds at every effort level (effort is how much work a scan does). Each candidate finding goes to independent verifiers whose job is to disprove it. They work from the code itself, not from the write-up of the candidate, and they are told to call it a false positive unless they can confirm a real path to exploitation. Candidates that fail are discarded and never shown. That filter is the reason the plugin's reports stay short, so Priya reads only what survived.